`src/index.mjs`, the Contract Reasoning server script in Anthropic's experimental Claude for Healthcare plugin, behaves according to how it is invoked. Run bare, it speaks MCP over stdio. Given a tool name and JSON, it runs one tool call as a CLI. Given a tool name and `-`, it reads the JSON from stdin, which allows a heredoc and avoids shell escaping for document text.

```
src/index.mjs
src/index.mjs <tool> '<json>'
src/index.mjs <tool> -
```